# Two Proposals, One Decision: Caching a Product Catalog Assistant on the Claude API

A retailer's catalog assistant sends a long system prompt and several tool definitions to the Claude API on each call. Two engineers submitted plans for adding prompt caching.

**Proposal A: add markers widely.** Attach `cache_control` markers (breakpoints that end a cached prefix) in several places, including one for the tools, and leave the prompt-building code untouched.

**Proposal B: investigate, then mark.** Follow five steps:

1. Locate the code that constructs `system`, `tools` and `messages`, and identify each input feeding them.
2. Label each input as never-changing, per-session, per-turn or per-request.
3. Verify that the rendered order agrees with that stability order.
4. Place breakpoints at the stability boundaries.
5. Audit for silent invalidators, meaning anything that changes the prefix unnoticed.

**Assessment.** Proposal A assumes that caching scales with the number of markers. It does not: if volatile content renders ahead of stable content, no quantity of markers will help, whereas correct ordering makes most caching work for free. Proposal A never examines the order.

Its separate marker for the tools is also unnecessary for this goal. Tools render before system, so a breakpoint on the last system text block caches the tool definitions and the system prompt together.

**Decision.** The team adopted Proposal B. Its first two steps showed that both the tools and the catalog instructions never change, so step 4 produced the standard pattern for a large system prompt shared across many requests:

```json
"system": [
  {"type": "text", "text": "<large shared prompt>", "cache_control": {"type": "ephemeral"}}
]
```